**Q: One field name, two different-looking values. I send `slack_channel_id` in the URL's query string and get a `slack_channel_id` back that doesn't match. Is the Claude Tag API broken?**

It's working as designed. In the Claude Tag API (a beta for Claude Enterprise organizations only), `slack_channel_id` and `slack_workspace_id` each mean two things, and the location decides which:

- **Query parameter:** Slack's own ID.
- **Request body or response:** the `id` that the Claude Tag API issues.

So the value that came back is the API's identifier for the channel. The ID you sent is Slack's, and in a body or a response Slack's own IDs always sit under `slack`, as `slack.channel_id` and `slack.workspace_id`. Compare your query value with `slack.channel_id` instead.